# Annotated script: resetting a Docker Compose stack for self-hosted Claude Managed Agents

An operator drafted this script to turn on the Files API, which is in preview for self-hosted Claude Managed Agents. The stack keeps file contents in its `files` volume through this entry in `compose.config.yaml`, and the host has the required 1 GiB of memory to spare:

```yaml
files:
  store: {backend: directory, directory: {path: /srv/files}}
```

```bash
export COMPOSE_FILE=docker-compose.egress.yml
docker compose down -v
```

**Line 1 lists too little.** `COMPOSE_FILE` must name every file, including `docker-compose.yml` and any `docker-compose.override.yml`. A stack with a custom project name also exports it as `COMPOSE_PROJECT_NAME`.

**Line 2 destroys data.** `docker compose down -v` deletes the `files` volume with all of its files. A database backup can't restore them, since it excludes file contents. The server doesn't encrypt those contents either, so the operator backs up and encrypts the store.

**A cleanup step is missing.** Compose forwards three variables to the server unless they are unset, and the server would use them for model calls.

The corrected version:

```bash
unset ANTHROPIC_BASE_URL ANTHROPIC_API_KEY ANTHROPIC_AUTH_TOKEN
export COMPOSE_FILE=docker-compose.yml:docker-compose.egress.yml
docker compose stop sandbox
docker compose up -d --force-recreate cma-server sandbox
```

Before the two `docker compose` lines run, clients must be stopped and no session may be `running`. Idle sandboxes then get 1 minute more than `CMA_SANDBOX_MAX_IDLE`, or 2 minutes if it's unset, to save their memory store files. Clients return once the server's startup store test has passed and `docker compose logs sandbox` shows `sessions get their files under /mnt/session`. Every later change to `files.store` needs the same sequence.